Kenji pastes the address of a library's changelog into Claude Code in his terminal and asks Claude to read the page. The tool that retrieves pages isn't available. He wonders whether moving the task to a cloud session would get around it.

His employer, a clinical-trials company on Claude Enterprise, has the HIPAA configuration applied. With it applied, in either the unified or the earlier version, the WebFetch tool is off in Claude Code in the terminal. Web search still works there, so Kenji can ask Claude to search for the library's changes instead.

Switching to the cloud wouldn't help. Cloud sessions aren't available under the earlier configuration, and under the unified one WebFetch is off in cloud sessions too, even after an Owner turns them on.